**3 + 3 + 6 + 4 + 2: an advisor model tally**

Add three Claude Fable models, three Claude Mythos models, six Claude Opus models, four Claude Sonnet models and two Claude Haiku models, and the total is 18. Opus is the largest group and Haiku the smallest. The tally describes the models listed for the advisor tool, which pairs a faster executor with a stronger advisor, through the beta Messages API offering on Claude Models on Google Cloud (Anthropic managed).